Berth leases, mooring applications and fee schedules all reach a marina's office software as PDFs. The developer taught Claude to read them, complete them and combine them, then summed up the whole package in three words: "Helps with documents."

That package is an Agent Skill, and those three words are its `description`, the `SKILL.md` field that makes discovery possible. `Helps with documents` is a vague description to avoid, as it names no file type, no action and no occasion for use. Anthropic's effective PDF Processing example covers the same ground with specifics:

```yaml
description: Extract text and tables from PDF files, fill forms, merge documents. Use when working with PDF files or when the user mentions PDFs, forms, or document extraction.
```

With this wording, Claude has the actions (extract, fill, merge) and the trigger terms (PDFs, forms, document extraction) it needs when a harbor clerk uploads a mooring application.